Two engineers at a ski resort disagree about their lift-staffing agent. One says that a partial update once wiped its list of helpers. The other says she sends partial updates weekly and nothing ever disappears.

Both are describing real behavior of Claude Managed Agents (beta), where the `multiagent` block configures an agent's subagents, workflow runs and advisor model. The meaning of an omitted setting depends on which update it is missing from:

| Update | Omitted setting |
| --- | --- |
| Switches the agent from `coordinator` to `multiagent_20261001` | Takes its default, because the whole block is replaced |
| Sent to an agent already on `multiagent_20261001` | Keeps its stored value |

The first engineer's update was the type switch. It left out `subagents.predefined_agents`, so that list fell back to empty. The second engineer's updates came afterward. The switch needs the whole block in one update, including the agent list and the advisor, while later updates can carry only what changes.